**Is compaction just a boolean flag like `compact=True` on `messages.create`? Python SDK.**

No. Compaction, the Claude API's beta server-side summarization of earlier context, takes three things in the Anthropic Python SDK: the beta method, a beta name and a `context_management` edit.

```python
import anthropic

client = anthropic.Anthropic()
messages = [{"role": "user", "content": "Help me plan a database migration"}]

response = client.beta.messages.create(
    betas=["compact-2026-01-12"],
    model="claude-opus-5-6",
    max_tokens=16000,
    messages=messages,
    context_management={"edits": [{"type": "compact_20260112"}]},
)
messages.append({"role": "assistant", "content": response.content})
```

The two identifiers are spelled differently: hyphens in `compact-2026-01-12`, an underscore in `compact_20260112`. Supported models are Fable / Mythos 5/5.1/5.2, Opus 4.6+ and Sonnet 4.6+. Summarizing starts when input tokens reach the trigger, 150K by default. The last line appends the full content so that any `compaction` block goes back on the next request.